Claude can use a renovation spreadsheet to map out the installation sequence and help the user understand each step. It can explain what happens first, what cannot start until something else is done, and where contractors typically wait on each other. Claude can also be asked how a delay changes the schedule, for example what a cabinet delivery arriving three weeks late does to the timeline.